**I remember a colleague saying something specific in a call last month. With Fireflies connected, can Claude find the exact words and when they were said?**

Yes. The Fireflies listing in the Claude marketplace says that Claude can pull exact quotes together with the moment they were said. To locate the meeting, Claude can search in four ways: by keyword, by person, by date or by channel. In your case, the colleague's name, the month and a word you recall from the remark all match those search options. The transcripts that the Fireflies connector supplies are full transcripts carrying speakers and timestamps.